**How to sign in as an admin with the `ant` CLI and call the Claude Admin API from Python**

These steps produce an access token with the `org:admin` scope, which the Admin API accepts for managing your organization. You need the admin role and the latest version of the `ant` CLI. The commands change environment variables, so work in a shell that you keep for administration.

```bash
ant profile list
unset ANTHROPIC_API_KEY
ant auth login --profile admin --admin
export ANTHROPIC_AUTH_TOKEN=$(ant auth print-credentials \
  --profile admin --access-token)
```

1. `ant profile list` shows your profiles, with an asterisk beside the active one. Write that name down so that you can return to it.
2. Unsetting `ANTHROPIC_API_KEY` matters because the SDK and the CLI choose the key over the token whenever that variable is set.
3. The login uses a separate profile called `admin`. Its `--admin` flag adds `org:admin` to the scopes that a sign-in already requests.
4. After the export, the SDK and the CLI send this token on every call from this shell, no matter which profile is active.

Test the token with the Python SDK. The default client picks it up from `ANTHROPIC_AUTH_TOKEN`:

```python
client = anthropic.Anthropic()

organization = client.organization.retrieve()

print(f"id: {organization.id}")
print(f"name: {organization.name}")
```

Be aware of how far the sign-in reaches. An ordinary sign-in works in one workspace, whereas an admin sign-in can change things across the whole organization. The login also makes `admin` the CLI's active profile, and your other shells share that setting. Clients there that rely on the active profile can run as an admin until you switch back.